A good error message from an MCP server is specific about the problem and tells the caller what to try next, as in the suggestion "Try using filter='active_only' to reduce results." It does this while keeping internal implementation details out of the text. Alongside the message, the server should properly clean up its resources when an error occurs. This guidance is found in the MCP Server Best Practices reference that ships with Anthropic's mcp-builder skill.